After a request for a single organization member succeeds on the Claude API, the caller receives an object describing the person whose user ID was in the URL. For the Get User endpoint, `GET /v1/organizations/users/{user_id}`, the return type of that response has a specific name: it is an `OrganizationUser` object.